**Can I change Claude Code's auto mode rules without editing JSON?**

*I'm new to Claude Code and a bit nervous about hand-editing config files. Is there a menu where I can see what the auto mode checker goes by and change it?*

Yes, in the Claude Code CLI. Type this in your session:

```text
/permissions
```

Then select the **Auto mode** tab. It lets you view and edit the rules of the classifier, which reviews Claude's tool calls in auto mode. You can also edit the `environment` entries, which tell the classifier which repos, buckets, and domains you trust. No settings file needs to be opened.

The tab appears only when auto mode is available to your session, so you won't see it otherwise. The desktop app's `/permissions` doesn't have this tab.